**Inside `_state.json` (Claude API hill-climbing)**

`_state.json` sits in the working directory of a `/claude-api hillclimb` loop, `.claude/hillclimb/<flow>/` by default. That loop repeatedly changes a Claude-powered app and reruns a fixed eval. The file combines loop state with report config. Only the split ids, `train_ids` and `test_ids`, are required.

```json
{ "current_round": 2, "reps": 2,
  "goal": {"target": "pass", "direction": "higher", "hold": ["cost_usd"]},
  "approve_each_round": false,
  "best": {"round": 1, "test_score": 0.70},
  "train_ids": ["case_01", ...], "test_ids": [...] }
```

The remaining keys are `harness_paths`, `harness_sha`, `metrics`, `perf_fields` and `prices`. In `best`, `round` is 0-indexed, and 0 is the baseline.